# Code review: lifecycle handling in an MCP Events client

This review covers a client for the Events extension of the Model Context Protocol (SEP-3415, created 2026-10-05, status Final) that supports poll, push and webhook delivery.

**Unsubscribing by subscription id.** The shutdown routine sends the derived `id` that it stored after subscribing. That value is not accepted as input. Keep `name`, `arguments` and `delivery.url` instead, since subscriptions resolve by `(principal, delivery.url, name, arguments)` and `principal` comes from the authorization layer. Send these `params` and expect an empty `Result`:

```json
{
  "name": "incident.created",
  "arguments": { "severity": "P1" },
  "delivery": { "url": "https://proxy.example.com/hooks/client123" }
}
```

**Calling `events/unsubscribe` for every mode.** Restrict it to webhooks. For poll, stop polling. For push, close or cancel the `events/stream` request.

**Skipping cleanup on the assumption that everything expires.** That holds for subscriptions with a TTL: they lapse when refreshes stop, and unsubscribing merely ends deliveries immediately and releases server resources sooner. No-expiry subscriptions never lapse, and this call is the only cleanup a client can start for them, so make it. (Servers granting no expiry MUST NOT depend on its arrival.)

**Saving the cursor only when an event arrives.** The cursor is the client's position in the event stream, and during a quiet spell a stale one can slip outside the upstream's retention window. Also persist the `cursor` from each poll response, including those where `events` is empty, from the push heartbeat, and from each `events/subscribe` refresh response. All three are safe to store exactly like a cursor from a delivered event. The webhook refresh value is the same watermark used in delivery payloads and never runs ahead of unacknowledged events.